A podcast editing suite sends different jobs to different Claude models: chapter markers to one, show notes to another. Its maintainer is writing a runbook for blank reasoning, cut-off answers and lost cache hits, and wants to know which model IDs the runbook can cover.

Claude Platform's thinking troubleshooting guidance for the Claude API is marked stable and lists these supported models:

- Fable: `claude-fable-5-2`, `claude-fable-5-1`, `claude-fable-5`
- Mythos: `claude-mythos-5-2`, `claude-mythos-5-1`, `claude-mythos-5`, `claude-mythos-preview`
- Opus: `claude-opus-5-6`, `claude-opus-5-5`, `claude-opus-5`, `claude-opus-4-8`, `claude-opus-4-7`, `claude-opus-4-6`, `claude-opus-4-5-20251101`
- Sonnet: `claude-sonnet-5-6`, `claude-sonnet-5-5`, `claude-sonnet-5`, `claude-sonnet-4-6`
- Haiku: `claude-haiku-5-5`, `claude-haiku-4-5-20251001`

The listed models don't all behave alike. Some fixes name particular models, such as Claude Opus 5.6 and Claude Sonnet 5.6, so the runbook records which model each symptom came from.